**Why does the environment worker skip my `X-Api-Key` header?**

*I set `X-Api-Key` on my Anthropic client so our proxy stays happy. Normal calls include it, but requests from the environment work poller and worker don't. Did I misconfigure something?*

That behavior is expected in the Go and TypeScript SDKs for Claude API version `2026-10-21`. The environment work poller and worker receive a key of their own, and so they omit these client-level headers from the requests they make.

In Go, `environments.WorkPoller` and `environments.EnvironmentWorker` skip an `X-Api-Key` that you set by hand. In TypeScript, the poller and worker omit both the `X-Api-Key` and `Authorization` entries of `defaultHeaders`. The client-level header workaround therefore doesn't reach their traffic.